**Q: Our business logic changes often. My understanding is that Jedify's context is meant to keep up with that and isn't a one-time snapshot. Correct?**

That matches what Jedify's listing in the Claude marketplace claims. Jedify is a plugin that provides a governed context layer over an organization's data and knowledge, and the listing states that "the context stays synchronized as your data and business logic change." Two kinds of change are covered by that statement: changes to the data and changes to the business logic. The listing says this synchronization helps AI agents deliver more accurate, consistent and trustworthy results, and it applies the claim to both analytical workflows and agentic workflows.